**Worked example: a new support agent at Coinbase**

This illustration follows a hypothetical new hire at the cryptocurrency exchange Coinbase, using the capabilities described in Anthropic's customer case study of Coinbase's work with Claude. The case study does not identify a model version. The situation is routine for the company, since Varsha Mahadevan, Senior Engineering Manager at Coinbase, said, "New agents join weekly and require proper training and familiarity with procedures."

1. **Learning a procedure.** The agent does not yet know how a certain kind of inquiry is handled. Coinbase's agent assist tool, which runs on Claude and supports human agents, can explain procedures and give access to relevant information. Mahadevan said the Agent Assist chatbot streamlines onboarding by letting new agents query knowledge bases.

2. **Working with loosely formatted text.** Suppose the customer's message is long and follows no set format. According to Mahadevan, the tool efficiently processes a wide range of unstructured text inputs.

3. **Writing the reply.** The tool helps the agent draft a response and offers multi-lingual support. Mahadevan called it highly efficient not to spend time or effort refining responses in multiple languages for the customer.

4. **The self-service route.** A customer with a similar question might instead search Coinbase's help center. There Claude is used to make results more relevant and to generate concise answers, drawing on Coinbase's existing knowledge bases and customer data.

Customer data also figured in what Coinbase wanted to do next. Its future plans, as the case study listed them, included expanding personalized support enriched with customer data and applying AI across more business functions. The same list covered custom fine-tuned models for specialized tasks and the exploration of AI in crypto trading, security, and product development.